# Calling Claude Tag Detach Bundle with curl

Detach Bundle, a beta Claude Tag endpoint of the Claude API, can be called with curl to detach a Bundle from a Slack channel or Slack workspace:

```bash
curl https://api.anthropic.com/v1/organizations/claude_tag/bundles/$BUNDLE_ID/targets/$TARGET_ID \
    -X DELETE \
    -H 'anthropic-version: 2026-10-21' \
    -H 'anthropic-beta: experimental-claude-tag-2026-10-21' \
    -H "Authorization: Bearer $ANTHROPIC_API_KEY"
```

`$BUNDLE_ID` is the Bundle's `capp_` identifier, `$TARGET_ID` is the Bundle Target's `btgt_` identifier, and the API key travels as a Bearer token in the `Authorization` header.